**Q: Claude is behaving according to a setting I never put on this Slack channel. How can I tell where it's coming from?**

A Claude Tag channel also gets settings from its workspace and from the **Slack** page in Claude Tag settings. To see the combined result, read the channel with `include_inherited=true` in the Claude Tag API (beta, Claude Enterprise plans), with the channel's `slch_` ID in `CHANNEL_ID`:

```bash
curl \
  "https://api.anthropic.com/v1/organizations/claude_tag/slack_channels/$CHANNEL_ID?include_inherited=true" \
  -H "x-api-key: $ANTHROPIC_API_KEY" \
  -H "anthropic-version: 2026-10-21" \
  -H "anthropic-beta: experimental-claude-tag-2026-10-21"
```

The response's `settings` field lists the values that apply to the channel, and its `sources` field tells you where each value comes from.